**We're disabling local Code sessions in Claude Desktop and shipping several preset SSH servers. Does the order of the list matter?**

Yes, the first entry matters. Claude Desktop selects the first `sshConfigs` entry for any user who hasn't selected a connection or added one in the app. Before you set `disableDesktopLocalSessions` to `true`, make that first entry a host that `sshHostAllowlist` allows and that all of the affected users can use. If you define connections in two places, note which list leads: Claude Code's entries come before those in your Claude Desktop configuration, so the first of Claude Code's entries is the one to check.